Kofi's ticketing site for local theaters uses a coding agent on Claude Opus 5.5 at default settings. He wants a couple more points of success and has heard that the frontier model, turned all the way down, is a bargain.

Turning Opus up one step measured cheaper. Effort is the setting that trades cost for intelligence, and Anthropic compared levels on the 463 problems of its SWE-bench Pro subset whose reference solutions pass without network access:

- Claude Opus 5.5 at its default: 93.1% solved, $0.22 USD per solved task
- Claude Opus 5.5 at `high`: 95.5%, $0.30 USD
- Claude Fable 5.2 at `low`: 94.6%, $0.39 USD

At a similar pass rate, Opus 5.5 costs less per solved task on these problems. Kofi should try `high` on his own issues and check that the pattern holds there.